**What an athlete's meal plan from Claude was asked to contain**

An accurate daily calorie amount comes first, followed by the protein, fat and carb amounts and the time to eat each meal. Only foods that fit the athlete's restrictions may be used, every portion size is given in grams, and the plan stays budget-friendly if that was mentioned. These six requirements are the guidelines added to the meal planning prompt in Claude Academy's Claude with Google Cloud's Vertex AI course.